PDFs by URL is a capability that an organization admin can turn off in the Claude Console. Once it is off, a request to Claude that references a PDF by its URL fails, and the error code is `organization_media_urls_disabled`. Two ways of supplying the document remain: sending the PDF as base64 data, or uploading it with the Files API and referencing its `file_id`.